Reaching for the arrow keys bothers Ana, a technical writer who keeps her hands on the home row. She wants to move through Claude Code's option lists without stretching.

The defaults already help. Generic lists use the `Select` keybinding context, where `select:next` is bound to Down, J and Ctrl+N, and `select:previous` to Up, K and Ctrl+P. For longer jumps, `select:pageUp` (PageUp) and `select:pageDown` (PageDown) move one page of options, while `select:first` (Home) and `select:last` (End) go to the first and last option. `select:accept` (Enter) accepts the selection, and `select:cancel` (Escape) cancels it.

To bring accepting closer as well, Ana runs `/keybindings` and adds this to `~/.claude/keybindings.json`:

```json
{
  "bindings": [
    {
      "context": "Select",
      "bindings": {
        "o": "select:accept"
      }
    }
  ]
}
```